**How do I pick which SSH client Claude Desktop uses on Windows?**

Use the `sshTransport` key, which gives you three choices for SSH remote sessions:

* **Unset**: new hosts and new PCs use the device's OpenSSH client. This default applies to Claude Desktop 4.16336.0 or later, and earlier versions default to the built-in client for every host.
* **`system-openssh`**: every host uses OpenSSH.
* **`builtin`**: every host uses Claude Desktop's built-in SSH client. If `sshClientPath` starts with `%LOCALAPPDATA%\`, remove that key, or SSH connections fail.

For anything other than `builtin`, confirm that the device meets the OpenSSH client requirements and decide whether to allow saved passwords. If you set the key and use a bootstrap server or the Enterprise Admin Console, set it there and not only in the registry.